Video calls, store and restaurant apps, wallet passes and tickets, parking and transit apps, QR-code menus and phone basics are among the topics described for a skill that helps plan, fund, run and measure a hands-on digital class for older adults. On the Claude marketplace page for the Senior Digital Skills Class plugin, it is the only item under "What's included". That skill is named `senior-digital-skills`.